# Code review: a launch script after the upgrade to Claude Code 2.1.333

A teammate submitted this line for an automated job that moved to Claude Code 2.1.333, released on November 30, 2026:

```bash
claude -p --allowedTools Read Edit Write
```

**Comment 1: pass the tool list as one value.** That release changed `--allowedTools` and `--tools` so that some lists given as several values stop the launch. Quote the list and separate the names with commas:

```bash
claude -p --allowedTools "Read,Edit,Write"
```

**Comment 2: check what the SDK part of the job expects from background work.** In 2.1.333, SDK sessions began ending their background commands, monitors and wakeups once the host is gone and no subagent is running. If the job depends on the earlier behavior, opt out in the environment:

```bash
export CLAUDE_CODE_PRINT_BG_WAIT_CEILING_MS=0
```

Whatever reads the stream-json output should also expect `keep_alive` lines, which the same change added.

**Comment 3: look at the `SessionEnd` hook on the self-hosted runner.** On some Linux hosts, a `SessionEnd` hook that passes its time limit now takes the background programs it started down with it, another change from 2.1.333. Either make the hook finish in time or move the work to the post-session hook.

**Comment 4: tracing and Code Mode can be used together.** The release made Code Mode available in sessions that have OpenTelemetry tracing on. Each tool call made by Code Mode's code gets its own spans, so those calls can be followed one by one in the job's traces.